A ski resort's snow-report agent has to call a function the resort wrote itself, one that reads the lift sensors. Its per-session image currently starts the stock command-line worker:

```dockerfile
ENTRYPOINT ["ant", "beta:worker", "run"]
```

In Claude Managed Agents (beta), a self-hosted sandbox that must serve custom tools needs an SDK entrypoint in place of `ant beta:worker run`. The same swap applies when the sandbox must use memory sync settings other than the defaults.

The new entrypoint is a program that constructs `EnvironmentWorker` and calls `handle_item()` in Python, `handleItem()` in TypeScript, or `HandleItem()` in Go. That method reads the same `ANTHROPIC_*` variables that a spawn script forwards, such as `ANTHROPIC_SESSION_ID` and `ANTHROPIC_WORK_SECRET`, so the resort's script can keep passing what it passes today.